**Plan approval and VS Code prompts in Claude Code 2.1.341**

Plan approval was improved in Claude Code 2.1.341 (December 9, 2026): if the user starts typing while "Yes" is selected, the words go to Claude as feedback. The release also changed permission prompts and questions in VS Code. They leave the keyboard in the message box, so the user can keep typing when one appears.